The `root-cause-capa` skill in the Claude for Manufacturing plugin sets an order of work for Claude that it summarizes as "Verify, then correlate". Time alignment, the reconciling of timestamps across plant systems, is to be verified before any pattern check is run. The outcome of that verification goes into the evidence appendix as a reported result rather than being left as an assumption.